A front-end developer wants to show users a titled checklist of the steps that an agent's background job intends to take, before those steps begin. So far she has been guessing the steps from chat messages.

Claude Managed Agents (beta) lists them on the `workflow_run.created` event, emitted once when the session's agent starts background work called a workflow run. The event's `name` is what the agent wrote, or a name that the server assigned. Its `description` is passed on as the agent wrote it, or is `null` if there was none. The `phases` array holds the phases that the run's plan declares, in the plan's order, and each phase has an `id`, a `name` and a `description` that is `null` if the agent gave none.

Her interface must allow for an empty `phases` array. The event comes from `GET /v1/sessions/{session_id}/events`.